# How to Write Up a Review in the review-pr Format

The file `.claude/commands/review-pr.md` in the anthropics/claude-cookbooks repository is a slash command that takes a pull request (PR) number or URL as `$ARGUMENTS`. Its description is "Review an open pull request and optionally post the review to GitHub". The steps below cover turning the analysis into the write-up that the command prescribes.

**Start from the agent's findings.** Claude hands the diff and changed files to an agent through the Task tool, setting `subagent_type: "code-reviewer"`. The agent looks at documentation and comments, performance considerations, security concerns, potential bugs or issues, and code quality and best practices.

**Open with the verdict.** Under a "PR Review" heading, give a Recommendation of APPROVE, REQUEST_CHANGES or COMMENT, followed by a Summary of 1-2 sentences on what the PR does.

**List the required work.** The heading "Actionable Feedback (N items)" introduces a checklist, and checkboxes let authors track progress:

```
### Actionable Feedback (N items)
- [ ] `file.py:42` - Description of issue or required change
- [ ] `notebook.ipynb` (in cell with `some_code = ...`) - Description
```

The first line shows a file:line reference, which should be used where possible. The second shows the rule for Jupyter notebooks: identify the location by a code snippet instead of by cell number.

**Finish with the Detailed Review.** It has four subsections. Code Quality analyzes code patterns, readability and maintainability. Security covers any security considerations, Suggestions holds optional improvements, and Positive Notes records what was done well.